Double capture happens when one adverse event is recorded both as solicited, meaning specifically asked about, and as unsolicited, and a trial's reporting and data collection system should be planned to prevent it. A protocol therefore says which events are solicited and how unsolicited ones are captured. It also gives a collection window, such as Days 0-28, and notes how long serious adverse events are gathered, usually for the whole study. These instructions sit in 8.3.4 of the clinical-trial-protocol skill's template in Anthropic's anthropics/healthcare repository.